Moving off Claude Opus 5.5 need not change the base price per token or the size limits. The suggested migration target keeps the rate of $4 input and $20 output per MTok (million tokens), the 1M context window and the 128K synchronous max output. It pushes the reliable knowledge cutoff, the date through which knowledge is most extensive and reliable, from June 2026 to October 2026. That target is Claude Opus 5.6, the current Opus model.